**Two auth rules for contributors to Anthropic's Python SDK**

If a caller passes a value to a client constructor and an environment variable for it is also set, the passed value wins in `anthropics/anthropic-sdk-python`. Code should consult the environment only where the argument is `None`. A second rule from the repository's CLAUDE.md concerns helpers that need bearer-token authentication. Per-call `extra_headers` is the wrong tool for them; they work through a scoped sub-client obtained from `_copy_client_with_bearer_auth`.